A build engineer runs `claude -p` from a nightly script, while her colleague embeds Claude in a TypeScript service through the Agent SDK. Neither wants these automated runs to leave conversation records behind, since Claude Code writes transcripts to disk unencrypted.

Each has a dedicated switch. For a Claude Code `-p` session, pass the `--no-session-persistence` flag:

```bash
claude -p "Summarize the failing tests" --no-session-persistence
```

In the TypeScript Agent SDK, set the `persistSession` option to `false`.

Both choices make the session skip writing its transcript. The flag belongs to `-p` sessions and the option belongs to the TypeScript SDK, so each person picks the one matching how the session starts. With either one, some session files still reach the disk. Debug logs, for example, are saved while debug logging is on.